`external_user_details` on a Claude Platform user profile holds optional details about an end customer, such as `country` and `reference_id`. A value stored there can be replaced later, but it can't be cleared. A placeholder would therefore remain until you overwrite it with something else. When you don't know a value, omit the field from the request.